Publishing a Sign in with Claude OAuth app (beta) widens its audience from test users to any Claude user, provided that Anthropic's review approves it. Do it after you've tested sign-in. The standard process isn't universal, so first check whether your case is one of the four that differ: the app also offers Linked billing, the app is for your organization only, Anthropic invoices your organization, or your default workspace is in the EU.